With four terminal windows open on one laptop, a game developer named Kofi sends a prompt in one of them and sees a message beginning:

```text
Could not refresh your login because another Claude Code process is refreshing it (or exited mid-refresh)
```

He assumes that he has been signed out, but this Claude Code message doesn't mean his login was rejected. His saved claude.ai login had expired and needed renewing. Claude Code processes on the same machine share a refresh lock for that renewal. Another process held the lock, or exited and left it behind, and the refresh made no progress while Kofi's session waited.

Claude Code stops the request before sending it, so his prompt never went out. His first step is to try again in a minute.